Priya builds the iPhone app for a language school, and teachers want to split a class of twelve into small conversation groups from inside the app. The breakout rooms reference in the Zoom plugin's meeting-sdk skill, a partner-built plugin in anthropics/knowledge-work-plugins, covers this for the Zoom iOS Meeting SDK. Breakout rooms are the smaller groups a host splits a meeting into, and iOS creates them through the `MobileRTCBOCreator` helper. One call creates a set number of rooms, and another creates a single room with a chosen name. Each completion block receives an `NSError`, which Priya checks to see whether the call failed.

```objc
MobileRTCMeetingService *meetingService = [[MobileRTC sharedRTC] getMeetingService];
MobileRTCBOCreator *boCreator = [meetingService getCreatorHelper];

[boCreator createBreakoutRoom:3 completion:^(NSError *error) {
    if (error) {
        NSLog(@"Error: %@", error.localizedDescription);
    } else {
        NSLog(@"Rooms created");
    }
}];

[boCreator createBreakoutRoomWithName:@"Engineering" completion:^(NSError *error) {
    // Handle result
}];
```